Three or more payment failures in one week are enough for a red status, as is a single failure larger than 1,000. One failure above 200 produces yellow. The figures 200 and 1,000 are counted in the currency the business invoices in. These are the default failed transactions thresholds in `thresholds.md`, which belongs to the business-pulse skill in Anthropic's Small Business plugin.